Didit's listing in the Claude marketplace says that the Didit MCP server lets users create and manage verification sessions. It also says that users can build verification workflows, and that those workflows support conditional branching and webhooks. The server uses MCP, the Model Context Protocol, to give Claude access to Didit's identity and fraud stack over natural language.